A student browsing Anthropic's TypeScript SDK wants to know which files a person wrote and which a machine produced. He searches for a "do not edit" banner, finds none, and starts guessing from folder names.

The CLAUDE.md in anthropics/anthropic-sdk-typescript explains why both approaches fall short. Most of the repository is generated from the OpenAPI spec, with hand-written code on top. Generated files carry no marker comment, and many of them contain hand-written methods, imports and whole blocks. For example, `stream()`, `parse()` and `toolRunner()` in `src/resources/beta/messages/messages.ts` are hand-written. A file's location therefore doesn't show who owns a given line.

This guidance sits under "Rules every generated repository shares". The guide says these rules don't depend on the language, and that the SDKs for this API in other languages carry the same text.